**`updated_at` moved, but nobody edited the group's settings**

*Okay, odd one. I track `updated_at` on our groups' Claude Code managed settings to spot edits, and it jumped for a group nobody touched. Bug?*

Probably not. In the `BetaClaudeCodeRBACGroupManagedSettings` object that the Claude API's Get RBAC Group Claude Code Managed Settings endpoint returns, `updated_at` records the last time either of two things changed: the RBAC Group's settings, or its position in the order of groups. A group's position changes whenever the number of groups ahead of it changes, so the timestamp can advance while the group's own settings stay identical. A new `updated_at` alone therefore doesn't prove an edit. The value is an RFC 3339 timestamp. This behavior belongs to the Claude Code Managed Settings API, which is in beta and available to Claude Enterprise organizations only.